**Q: Do I need a separate image for the Modal version of the claude-cookbooks research agent?**

No. Tier 2 of the hosting examples in Anthropic's claude-cookbooks repository runs the same `hosting/Dockerfile` image that the local Docker and Kubernetes tiers use. On Modal, that image is started through `modal.Sandbox`. According to the cookbook, this setup gives you three things: a public HTTPS URL for the agent, scale-to-zero, and no infrastructure to manage. Since the image is shared, the research agent and its HTTP interface on Modal match what you would get from the other two tiers.